**Which field shows how often a plugin was called?**

*Looking at one day's rows from the plugin analytics call. Where's the raw usage number, and where's the name?*

In the response from the Claude API's beta Get Plugin Usage endpoint (`GET /v1/organizations/analytics/plugins`), `invocation_count` gives the number of plugin invocations on the requested day, and `plugin_name` is a string holding the plugin's name. Unlike `distinct_user_count`, `invocation_count` tallies invocations rather than people.

Two names need care. `third-party` is an aggregate bucket for plugin activity where the reporting client supplied no plugin name. `anthropic-skills` is usually not a plugin that members installed; it collects use of skills the Claude desktop app adds to some Cowork and Claude Code sessions it runs.